**The file store test at startup**

The file store test runs on each self-hosted Claude Managed Agents server when it starts, checking the storage behind the Files API (preview). Print its result:

```bash
# Kubernetes
kubectl -n cma-server logs -l anthropic.com/role=server --tail=-1 | grep 'file store'
# Docker Compose
docker compose logs cma-server | grep 'file store'
```

A ready store logs `the file store works: the server wrote, read and deleted an object`. A failing one logs `the file store failed its check`, with the cause in that line's `error` field. Seeing neither means you should read the logs to confirm the server started.